Every evening, a Ruby worker at a logistics company submits the day's delivery notes to Claude as one bulk job. One night the worker restarted during a deploy, and the job's identifier, held only in a local variable, was gone from the app.

A Claude API Message Batch, a set of message requests submitted together, can take up to 24 hours to process. That is long enough for a process to exit, so the `batch.id` returned by `client.messages.batches.create` in the Ruby SDK should be stored somewhere durable, such as the app's database, right after creation.

```ruby
batch = client.messages.batches.create(requests: requests)
puts "Created #{batch.id}" # store it: a batch can take up to 24 hours
```

The ID is what later calls take: `client.messages.batches.retrieve(batch.id)` checks the status, and `client.messages.batches.results_streaming(batch.id)` reads the output.